**Q: Was Palo Alto Networks doing anything with Claude in its build pipeline, beyond helping people write code in an editor?**

It was. According to its Claude Platform case study, Palo Alto Networks was pioneering an AI post-processing system that uses Claude to improve code quality and security in CI/CD (continuous integration and continuous delivery). The system performs three tasks automatically: it improves variable names, it adds code comments for readability, and it generates unit tests. The case study says that the system does this while maintaining Palo Alto Networks' rigorous security standards.